**Avoiding a default-looking spreadsheet**

When a planning workbook should look like consulting work and not a plain spreadsheet, the request to Claude can say so directly. It can ask for premium formatting, for advanced Excel features, and for a professional color scheme in place of Excel's default colors. Such design-quality instructions go in the same prompt that asks Claude to build the program design toolkit, the multi-sheet Excel workbook for planning a program.